With five parallel conversations going about one service, a tech lead named Andre has become the courier. He rereads old threads to find who changed the login code and copies conclusions from one conversation into another.

Claude can do that legwork in the Code tab of Claude Desktop, where each conversation is a session. From any of them, it can list Andre's other Code tab sessions, read what each has been doing, and send messages between them. He asks in plain language, for example "which session touched the auth refactor?" or "tell the payments session the schema changed".

Housekeeping works the same way: he can ask Claude to rename or archive a session, such as archiving the ones whose PRs have merged. This reaches only local, SSH, and WSL sessions that the desktop app runs itself.